**Q: How can I tell whether a project tag key is archived, and when it was created?**

Two timestamp fields on the `BetaProjectTagKey` object answer this. `created_at` is the RFC 3339 datetime at which the tag key was created, formatted like `2019-12-27T18:11:19.117Z`. `archived_at` is the RFC 3339 datetime at which it was archived, and it is `null` while the key is active, so a non-null value means the key is archived. To see archived keys at all, call List Project Tag Keys (`GET /v1/organizations/apps/project_tag_keys`) with `include_archived` set to `true`, since it defaults to `false`. The Admin API for project tags is in beta for eligible Claude Enterprise organizations.